**Split metadata and the 5-minute threshold**

Split metadata and the Tunnel OAuth configuration are two OAuth methods for an MCP tunnel connector in Claude Enterprise that share one saving rule. Under either method, Claude saves the MCP server's metadata and the authorization server's metadata together. Provided both reads succeed, Claude fetches the two documents again at sign-in when the saved copy is more than 5 minutes old.